**`client.Beta.Organization.ExternalKeys` in the Anthropic Go SDK**

`client.Beta.Organization.ExternalKeys` is the beta service of the Anthropic Go SDK that manages an organization's external keys. It has six methods, all under the path /v1/organizations/external_keys: `New`, `Get`, `Update`, `List`, `Delete` and `Validate`. `New` and `List` act on the collection path, while the other four take an `externalKeyID` string that identifies one key.

```go
client.Beta.Organization.ExternalKeys.New(ctx, body)                   // POST   /v1/organizations/external_keys
client.Beta.Organization.ExternalKeys.Get(ctx, externalKeyID)          // GET    .../{external_key_id}
client.Beta.Organization.ExternalKeys.Update(ctx, externalKeyID, body) // POST   .../{external_key_id}
client.Beta.Organization.ExternalKeys.List(ctx, query)                 // GET    /v1/organizations/external_keys
client.Beta.Organization.ExternalKeys.Delete(ctx, externalKeyID)       // DELETE .../{external_key_id}
client.Beta.Organization.ExternalKeys.Validate(ctx, externalKeyID)     // POST   .../{external_key_id}/validate
```